**Two companies, two years, four sub-questions**

A growth comparison between Uber and Lyft needs four figures: each company's revenue for 2020 and for 2021. The logged run in a Claude Cookbook Python recipe (March 1, 2024, configured with Claude Opus 5.5) asked for exactly those when given "Compare revenue growth of Uber and Lyft from 2020 to 2021". Both Uber questions went to the `uber_10k` tool and both Lyft questions to `lyft_10k`, each receiving its own answer. LlamaIndex's `SubQuestionQueryEngine` performed the split.